**A 400 versus `valid: false` for a bad branch name**

A mistyped but well-formed branch name, or a commit SHA shorter than 40 characters, is treated as a branch; when the GitHub repository lacks that branch, the result is a report with `valid: false`. A 400 is given for malformed values: empty, over 255 characters, including `..`, or using anything beyond ASCII letters, digits, `.`, `_`, `-`, `+` and `/`. This is how the Claude Enterprise Plugins API endpoint Validate Plugin Marketplace Repository handles its `ref` parameter.